**`human_review` in `org_workspace_policy_updated`**

`human_review` is a field of the `org_workspace_policy_updated` activity that Anthropic's Compliance API returns from `GET /v1/compliance/activities`. It tells whether a Workspace that retains inference data must have human review on or off after the Workspace Policy update. A `type` of `optional` allows either state, `required_enabled` means human review must be on, and `required_disabled` means it must be off. The field can be null, and it is present only when the organization is enabled for it.